**My `except TimeoutError` block was meant for slow Claude calls. Is that the right class, and does the first timeout end the call?**

Catch `APITimeoutError` instead, which is what the Anthropic Python SDK raises when a request times out. It is a subclass of `APIConnectionError`, and `__cause__` holds the underlying exception.

The first timeout doesn't end the call under default settings. Timeouts are among the errors that the SDK retries, so a timed-out request is retried twice by default, for three attempts in all. Keep that in mind when estimating how long your code can wait. If you want a timeout to surface after one attempt, create the client with `Anthropic(max_retries=0)`, which disables retries for all of that client's requests.